`external_key_in_workspace_policy` is an error code that the Claude API's Delete External Key endpoint can return. It comes with HTTP status 400 and appears as the value of `error.details.error_code` in the response body. The endpoint in question is the beta organization call `DELETE /v1/organizations/external_keys/{external_key_id}`, which deletes an external key config.